**Q: My shell always has `ANTHROPIC_API_KEY` exported. My understanding is that the Anthropic Terraform provider won't pick it up when I target Amazon Bedrock. Is that so?**

A: It is. With `platform = "bedrock"`, the provider ignores three environment variables: `ANTHROPIC_API_KEY`, `ANTHROPIC_AUTH_TOKEN`, and `ANTHROPIC_BASE_URL`. One similarly named variable is treated differently: if `ANTHROPIC_BEDROCK_BASE_URL` is set, the provider stops. Inside the provider block, five arguments aren't available on Bedrock, namely `organization_id`, `profile`, `api_key`, `auth_token`, and `base_url`, so leave them out of any block that sets `platform` to `bedrock`.